The Unreal Engine Skills plugin for Claude Code takes requests in natural language once it is connected to Unreal Editor's MCP (Model Context Protocol) server. Its claude.com listing gives five sample prompts: "Spawn a BP_Enemy at the player start location," "Create a new material instance from M_Base with roughness set to 0.3," "Add a Niagara emitter to the campfire actor," "Set up a montage in Sequencer for the intro cutscene," and "Run the automation tests for the inventory system."